The sweep report template of the ai-governance-legal policy-monitor skill (anthropics/claude-for-legal) lays out each REQUIRED gap with these fields:

```markdown
**Source:** [filename / output type that triggered this]
**What's happening:** [plain description of the new practice]
**Current policy:** [quote the relevant section — or "No coverage"]
**Gap:** [what's missing or inconsistent]
```

Suggested policy language follows, and it should be specific and consistent with the house style of the actual policy. An ADVISABLE gap lists the file it came from, a description, a quote of the current policy (or "Silent") and suggested language.